Dmitri has inherited the AWS setup of a podcast network. He would like to know which edition of Anthropic's setup instructions the access roles for the company's bucket were built from, and for one registration the value he finds in Terraform is empty.

The attribute to read is `setup_template_version` on `anthropic_beta_external_storage`, the resource in the public beta Anthropic Terraform provider for a bucket in the organization's own cloud account that Anthropic writes inference data to. It is read-only and holds the version of Anthropic's setup template whose IAM role names the storage was found to use at activation, the step when Anthropic checks the bucket.

A null value means that no version was recorded. That is the case for storage not yet activated or not on S3, so Dmitri can start by checking whether either applies to his empty entry.